**How to become a WG Member of an MCP working group, and stay one**

WG Member is the participation level in a Model Context Protocol (MCP) working group for sustained contributors with demonstrated expertise. It is the level counted for quorum. Below it are Observers, who follow the work with read access, may attend meetings and join discussion in a limited way, and Participants, who can propose agenda items and take part in async votes. Above it is the Lead, who sets the agenda, facilitates and escalates.

To reach the tier in a working group, or in an interest group that has adopted it, you need all three of these:

1. Participate steadily over 3 months, contributing code, specification text, reviews or documentation.
2. Be nominated by someone who is already a WG Member or a Lead of the group.
3. Receive no objection within 7 days from the Leads, Core Maintainers or Lead Maintainers.

Once you hold the tier, two responsibilities follow. Your name, organization and Discord handle have to stay current in the group's member list. You also need to keep taking part: after 3 consecutive months without participation you are moved to emeritus status, from which you may return by demonstrating renewed participation.

The tier also gives you a role in lazy consensus, the first decision step of a working group. A proposal is announced with a clear deadline, at least 5 days for a minor item and 10 days for a significant one, and silence counts as consent. As a WG Member you may block the proposal, but your objection must be documented and must either propose alternatives or give clear criteria for resolving it. When the deadline passes with no block, the proposal is accepted.